Polling too early is a hazard in the task design of SEP-1686, the Model Context Protocol (MCP) proposal created on 2025-10-20: the party that asked for a task could send `tasks/get` for its state while the receiving party is still creating it. The proposal closes this race by having the receiver announce readiness right after the task is created. That announcement is `notifications/tasks/created`, and it means `tasks/get` can now be used. The mechanism belongs to the experimental feature shipped in the `2025-11-25` specification; the draft specification moves tasks into the `io.modelcontextprotocol/tasks` extension.